**Q: I moved from Claude Sonnet 5.5 to `claude-sonnet-5-6` and never set an effort level. I'm still getting `high`, right?**

No. On Claude Sonnet 5.6, a Messages API request that leaves the effort level unset runs at `medium`. Claude Sonnet 5.5, Claude Sonnet 5 and Claude Sonnet 4.6 defaulted to `high`, so code migrated from any of those three models drops a level. The request still succeeds, which means no error alerts you to the change. You have two options: set the effort explicitly to `high` to keep the level you had, or test several levels on your own workload and pick the one that suits it.